**HTTP 403 in Claude Tag: `request blocked: federated connections work only in agent sessions`**

An HTTP 403 whose reason starts with `request blocked: federated connections work only in agent sessions` tells a Claude Tag user that the request came from a personal session, such as a direct message with `@Claude`. A personal session runs under a person's own account and can't use federated connections. The fix is to repeat the test from a new thread in a Slack channel where the federated connection applies.